**Troubleshooting AI Conversations About Teaching the AI Fluency Framework**

These entries apply to "Mapping Your Teaching Context," the exercise in Lesson 1 of Claude Academy's course on teaching AI Fluency, in which an educator talks through a teaching situation with Claude or another AI assistant.

**The AI does not seem to know which Framework is meant.** Check whether you shared the fluency summary attached to the lesson. It should be given to the AI before the exercise begins, so that the AI understands you mean the AI Fluency Framework.

**The AI is unclear about the four teaching approaches.** Share the video transcripts found in the Lesson 1 resources. They let the AI understand the linear, non-linear, focused and two-loops approaches.

**The discussion does not reflect your classroom.** Supply the details the exercise asks for: your teaching situation and course, your students' backgrounds, their typical AI experience and motivations, and constraints such as limited class time, technology access or institutional policies. Keep students' personal data protected while describing them.

**The summary is missing something.** The teaching context document is a structured summary that you ask the AI to synthesize from the discussion. Reviewing it is part of the exercise, so read it through and make sure all essential elements are captured before you save it.

**You are explaining your situation again in each new conversation.** Reuse the saved teaching context document. Sharing it at the start of a new teaching conversation, such as those in lessons 2 and 3, quickly establishes context with your AI partner.